**I've got a backend repo and a separate shared-library folder, and I'd love Claude to see both in one Code tab session in Claude Desktop. Do I have to decide up front, or can I bring in the second folder later?**

Both work for local and SSH sessions.

To set it up in advance, list the folders under **Folders** when you create or edit a saved environment, then start the session from that saved environment.

To add one mid-session, click **+** next to the prompt box and select **Add folder**. Be aware that a folder added this way gets no worktree, the isolated Git copy a session can run in. Claude works in that folder itself.